**Glossary: where the word "beta" appears in Anthropic's TypeScript packages**

**Beta feature.** A Claude API capability that developers can use ahead of its general release. Anthropic offers it early in order to hear feedback and to test the new functionality.

**`client.beta`.** The property of an `Anthropic` client, from `@anthropic-ai/sdk`, through which most beta API features are reached. For messages, the method is `client.beta.messages.create()`.

**Beta header.** The identifier that enables one particular beta feature. Context editing, for example, has the header `context-management-2025-06-27`. The header says "context-management" although the feature is called context editing.

**`betas` field.** The array in the message request that lists beta headers. Calling through `client.beta` is half of the job, and naming the feature's header in `betas` is the other half:

```typescript
const client = new Anthropic();
const response = await client.beta.messages.create({
  model: "claude-opus-5-6",
  max_tokens: 1024,
  messages: [{ role: "user", content: "Hello, Claude" }],
  betas: ["context-management-2025-06-27"]
});
```

**Beta client.** A platform client that itself has beta status. Google Cloud shows the distinction, because it has two TypeScript clients. `AnthropicGoogleCloud`, installed from `@anthropic-ai/google-cloud-sdk`, serves Claude Models on Google Cloud (Anthropic managed) and is in beta. `AnthropicVertex`, installed from `@anthropic-ai/vertex-sdk`, serves Claude Models on Google Cloud (Google managed). `AnthropicAws`, the client for Claude Platform on AWS, is also available in beta. Here "beta" describes the availability of the client, whereas an entry in `betas` turns on a feature in a message request.